**Q: Need a working example. Claude Code, managed from the Enterprise Admin Console. One local MCP server allowed, remote servers left alone.**

Enter this in the JSON on the console's **Claude Code** page:

```json
{
  "allowManagedMcpServersOnly": true,
  "allowedMcpServers": [
    { "serverCommand": ["node", "/opt/example/mcp-server.js"] },
    { "serverUrl": "*" }
  ]
}
```

The `serverCommand` entry holds the local server's exact command and arguments, so substitute your own. The `serverUrl` entry of `*` allows every remote MCP server that you haven't blocked. Once a developer who has that local server starts a new session, it appears in `/mcp` in Claude Code. Leave out the `*` entry if computers have their own `allowedMcpServers` list in managed settings, and note that Claude Code ignores this list when **Allowed plugin MCP servers** is filled in.